**Q: Am I right that, reviewing anthropic-sdk-python, I shouldn't even suggest adding input validation "for robustness"?**

That's correct. REVIEW.md in anthropics/anthropic-sdk-python says not to report a missing runtime check of an API response, a missing runtime type check of input the caller's types cover, or missing client-side validation. It adds that reviewers shouldn't suggest one as an idiom or for robustness.

There are two exceptions: a value that decides a security or permission question, and reading into an error body that may not be an object, where that read would otherwise throw. In the second case, the fields being read still pass through as-is.

The same "Don't report" list also excludes what an application can do to its own process, credentials or telemetry.